How much running or stopped time accumulated, when did something change, and how does one period compare with another? Questions like these are answered from process history, along with trends, averages, minimum and maximum values, and comparisons between tags, the named items whose values the Historian holds. In the Claude marketplace plugin for Timebase Historian, a time series historian, the skill listed for reading and analyzing that history is `analyze-history`.